**Design note: where data travels during a risk detection check**

Risk detection is the feature of self-hosted Claude Managed Agents in which Claude reviews agent sessions for risky behavior. Three parties take part in a check: your server, Claude, and your team. The exchange has four steps.

1. For every session that is new or has changed, your server sends the session to Claude along with the agent's setup.
2. Claude returns its findings to your server.
3. When automatic pause is enabled, your server pauses the agents that have several high-risk sessions.
4. Your server delivers the results and alerts to your team.

*What is sent.* Step 1 passes through your inference provider. The provider receives the content of each session under review, and that content includes any credential that shows up in a tool result. If an agent ran a tool whose output printed a secret, the secret is part of what the check transmits.

*Who pays.* Each review is a call to Claude Haiku 5.5, made through the same inference provider. Your organization is billed for the checks.

*What is kept.* Reviews are stored in your own database. Their lifetime is not ended by deleting the session they describe: remove a session, and the review of it remains in the database.